**`unprotected` in the srt Windows profile grant**

`unprotected` is a status in the Windows (alpha) profile grant of Anthropic Sandbox Runtime (srt). It marks an exclusion whose deny cannot be written and whose own access list lets the sandbox account read it. The grant did not open such a path and cannot close it; its owner or an administrator can. A session on such a grant starts, and this call returns a `profile_exclusion_unprotected` warning naming the paths, which the srt README says to show:

```
SandboxManager.getWindowsProfileReadWarnings()
```